Three things bother Priyanka, a biostatistician, about using AI. She holds sensitive data that she would rather not paste into a chat, she distrusts numbers that arrive with no working shown, and she doubts that she could ever hand off a multi-step job. The Claude Academy course AI Fluency for Scientists (beta) names these three abilities as its learning outcomes. By the end, a learner should be able to get help analyzing sensitive data without sharing the data itself. The learner should also be able to ask for answers that can be checked, with the code, assumptions and sources shown. Finally, the learner should be able to hand off a whole workflow and test whether the result can be trusted. Most lessons are hands-on exercises in Claude.